`claude_insights_report_viewed` is a Claude Compliance API activity (`GET /v1/compliance/activities`) recording that a Smart Report, an aggregate usage analysis identified by `report_id`, was viewed or downloaded in its default rendering. That rendering identifies no member of the organization. Viewing or downloading the rendering that attributes findings to individual members is recorded as a separate activity. The optional `admission_arm` field tells how the viewer was admitted: `"admin"`, `"delegate"` (a member allowed to run reports on a limited scope), `"share_recipient"` (a member the report was shared with) or `"unspecified"`.